A contractor has inherited a book club's web app with Zoom meetings embedded in it. She finds the Zoom secret sitting in the browser code, entry passes that last a long time, and a server route that hands a pass to anyone who asks. She wants to know what to change.

The Zoom plugin in Anthropic's knowledge-work-plugins repository has a Meeting SDK authorization reference whose security guidelines cover all three problems. The passes are JWT (JSON Web Token) signatures, which the Meeting SDK uses to authenticate users joining meetings.

First, signatures should be generated server-side, and the SDK Secret should not be exposed in client code. Second, expiry times should be short rather than long-lived; the reference's own example expires 10 seconds after generation. Third, the user should be validated before a signature is generated, and none should be generated for unauthenticated users.